**Can I use Managed Agents through a cloud provider, or only the Claude API?**

*I'd heard Claude Managed Agents was limited to Anthropic's direct API. Still true? And what beta flag does it use?*

It isn't limited to the direct API. Claude Managed Agents is offered on four platforms, with beta status on every one:

| Platform | Status |
| --- | --- |
| Claude API | beta |
| Amazon Bedrock | beta |
| Claude Platform on AWS | beta |
| Claude Models on Google Cloud (Anthropic managed) | beta |

The beta header value is:

```
managed-agents-2026-04-01
```

Amazon Bedrock and Claude Platform on AWS are two separate entries in that list. The feature is not eligible for zero data retention (ZDR), apart from self-hosted Managed Agents under Legacy ZDR.